**Credential Management on Anthropic's platform (Specialized Access)**

Credential Management is the Specialized Access requirement in Anthropic's Cyber Verification Program that controls how people and workloads authenticate. On each deployment platform through which the customer accesses the model, all Approved Users (the people approved under the grant) and all workloads must use short-lived credentials issued and managed by that platform's native identity service. For Anthropic's first-party API and Console, static or long-lived API keys are not permitted, including for interactive access to Claude Console, Claude for Enterprise, Claude Code, and other Anthropic application surfaces.